**A long job that will need a second service later**

Step one of a job touches Notion, and step five calls a different service whose key sits in another vault, or credential store. With Claude Managed Agents (beta), both vaults have to be named at the start, even though the second is not used until much later. Attaching it midway through a session update is not yet supported, and such a request is rejected. The vaults are chosen by passing `vault_ids` in the call that creates the session.